# How to give Claude Code access to another folder on Windows or macOS

Claude Code lets Claude use folders beyond the one it started in once you add them as working directories.

**1. Pick how long the access should last.** Pass `--add-dir <path>` on the command line to include the folder from startup. Run `/add-dir` if the session is already open. To make the folder part of your persistent configuration, add it to `additionalDirectories` in a settings file.

**2. On Windows, convert a network share first.** Most network paths can't be added as working directories, and the UNC share `\\server\share` is a typical case. The reason is that looking up the path can contact the host named in it. Map the share to a drive letter, then supply the drive at launch. With the share mapped to `Z:`, the command is:

```bash
claude --add-dir Z:\
```

**3. On macOS, account for background sessions.** Folders such as `~/Desktop`, `~/Documents`, and `~/Downloads` are protected. When Claude needs to read or write files there in a background session, the session host asks for access separately from your terminal. A read that fails with `Operation not permitted` in one of those folders is the sign that you need to grant folder access to background sessions.

**4. Know what to expect afterward.** The added folder behaves like the original working directory: files are readable without prompts, apart from the network path check, and edits depend on the current permission mode.